No opt-in is needed when an AWS account serving Claude through Amazon Bedrock already has zero data retention (ZDR). What remains is to determine which of your customers are eligible, relocate all other traffic to an account that has no ZDR, and then check the models and set the retention mode. The path differs for the remaining accounts. Having linked one in the Verification Portal earlier doesn't let you skip ahead, and its setup begins with the step called **Request access in AWS**.